A pet-sitting marketplace is trialing a commercial workload-identity product as a replacement for SPIRE. In the trial, someone set tokens to last eight hours, reasoning that the cap they had met when calling the Claude API was a SPIRE quirk they were leaving behind.

The cap belongs to Anthropic's side of Workload Identity Federation. Anthropic federates with any SPIFFE implementation that emits OIDC-compatible JWT-SVIDs (signed tokens carrying a workload's SPIFFE ID), and its token-exchange endpoint applies the same lifetime check to all of them. An identity token is rejected when its lifetime exceeds the federation issuer's configured maximum, which is 1 hour by default.

With the issuer at its default, the eight-hour trial tokens would be refused. The team needs to set the new product's JWT-SVID lifetime at or below the issuer's configured maximum.